The Airwallex Developer Model Context Protocol (MCP) server for Claude includes two simulation tools and two documentation tools among its 12. The simulation tools are `simulate_transfer_result` and `simulate_create_deposit`. The documentation tools are `search_public_docs` and `read_integration_best_practices`. Its Claude marketplace listing names both simulations and knowledge search as parts of the developer lifecycle that the server supports.